Anthropic's guide "Using LLMs to secure source code" (May 27, 2026) structures vulnerability discovery in three passes. The model first partitions the search space, for example by attack surface, endpoint, or component. Those partitions go to parallel discovery agents so that they don't converge on the same shallow bugs. A final system-level pass searches for vulnerabilities using the partition-level findings as context. Teams that tried brute force quickly hit diminishing returns, the guide reports: one "saw limiting returns" from sending more agents, and another got "tons of issues," most of them duplicates.